**Decision guide: what to expect from `/ip-legal:takedown` in four situations**

The takedown skill in the ip-legal plugin of Anthropic's claude-for-legal repository has three modes. `--send` drafts a DMCA takedown notice, `--respond` triages a notice the user received, and `--counter` drafts a counter-notice to get removed content restored.

**If the matter falls under a non-US regime.** The DMCA is specific to the United States, and the skill does not handle other regimes. For the EU DSA, the UK OSA, the India IT Rules and others, Claude's instruction is to flag the matter and route it elsewhere.

**If a takedown notice has arrived and the question is whether the sender is right.** Use `--respond`, but do not expect a ruling. Validating the sender's claim is outside what the skill does. The output is a structured read in which each authority is marked for a subject-matter expert to verify.

**If a notice or counter-notice is urgent and the warning step seems skippable.** It is not skippable. The gate is the warning and confirmation step placed before delivery, and the skill says it runs every time in `--send` mode and every time in `--counter` mode. Bypassing it is on the skill's list of things it does not do.

**If a counter-notice draft looks finished.** Treat it as unready to send. Counter mode closes with a note for the reviewer, shown only in chat, that describes the output as a draft for attorney review. According to the note, sending it is a sworn statement and consents to federal court jurisdiction in the claimant's district, and a licensed attorney reviews it before submission. Its last sentence is "Do not send this unreviewed."